After reading about half a dozen ways to lower Claude API costs, the developer of a podcast show-notes agent plans to switch all of them on in one pull request. A teammate asks how they would tell which change saved money and which one hurt the notes. Neither has seen the techniques working in real code.

The Claude API cost optimization cookbook gives them something to run. It is a runnable notebook that takes the levers from Anthropic's cost and intelligence guide and applies them to a working agent one at a time, with cost per task after each step. It is at platform.claude.com/cookbook/cost-optimization-cost-optimization.

Separate steps matter because the levers differ in kind. Free wins such as prompt caching cut spend without touching quality, while tradeoffs such as effort exchange cost for intelligence. The team runs the notebook, then ships one lever per pull request.